**Q: Second page of the Parameter Strategy Document: what goes on it?**

Page 2 of the template, from the Parameter Fixation Strategy skill in Anthropic's bio-research plugin, is titled "Strategy and Contingencies." It starts by naming one core fixed parameter, the project choice you will keep. For that parameter you write the rationale, your advantage (expertise, access or passion) and what it enables. Next comes a list of the parameters that should float, meaning they could change, each with a note on how to explore alternatives.

Under "If Core Assumptions Fail," the page plans failure scenarios. The template shows two. Each scenario names a specific failure mode, states which parameter to unfix, and gives two alternative configurations.